**`gateway.config.*` in the MCP tunnel Helm chart**

`gateway.config.*` is the set of Helm values that populates the rendered ConfigMap read by the MCP tunnel proxy (Claude Platform, research preview). A Compose deployment has a file in that role: `/etc/mcp-gateway/config.yaml`. Under both methods, four fields are required and have no default:

- `listen_addr`: address and port to listen on
- `tls.cert_file`: path to the server TLS certificate
- `tls.key_file`: path to the server TLS private key
- `routes`: map of subdomain or full hostname to upstream URL